Live output of Claude's words looks nearly the same in blocking and async Python. Blocking code opens `with client.messages.stream(...) as stream:` and loops with `for`. Async code opens `async with async_client.messages.stream(...) as stream:` and loops with `async for`. In each case the loop body is `print(text, end="", flush=True)`, and the thing being iterated is the Anthropic Python SDK's `stream.text_stream`, which yields the Claude API reply's text piece by piece.

```python
async with async_client.messages.stream(
    model="claude-opus-5-6",
    max_tokens=64000,
    messages=[{"role": "user", "content": "Tell me about comets"}]
) as stream:
    async for text in stream.text_stream:
        print(text, end="", flush=True)
```